Splitting text or an image into a separate, earlier `user` message is not a way around the ordering rule for async tools in the Claude Messages API. The rule says that a late result, a `tool_result` block following a call's running result, precedes other content. Back-to-back `user` messages get merged by the API, so whatever the first one holds still lands ahead of the late result in the second. Such a request is rejected before Claude is called, with the 400 error `` `tool_result` blocks must come before other content ``.